Whichever credential a developer holds, an API key or the access token from signing in with the `ant` command-line tool, most of a hand-written HTTP request to Claude stays identical. The Claude Platform quickstart declares a JSON body and sends the version value `2026-10-21` in both cases:

```bash
-H "content-type: application/json" \
-H "anthropic-version: 2026-10-21"
```

The method is `POST` both times, and the destination is the Messages API at `https://api.anthropic.com/v1/messages`. Only the authentication header differs between the two requests.